**Three reference points for an eval score, compared**

A model's score means little until it is set against what some other solver would get. The eval health checklist in Anthropic's `eval-audit-and-sweep` skill (the file `references/audit.md`, written for the "Picking the Right Model" workshop) has three task-design checks that each bring in a different point of comparison.

| Check | Applies to | Reference solver | Action |
|---|---|---|---|
| Class balance | Classification-style evals | A baseline that always predicts the same label | Report the majority-class baseline alongside model scores |
| Both-directions coverage | Evals that test a decision or behaviour | A model that always takes the action | Include both positive and negative cases |
| Human baseline | The task set as a whole | A competent human | Ask whether anyone has measured that score |

The first two checks guard against a solver that does no real work. When expected labels are heavily skewed, a constant prediction looks deceptively strong, which is why the distribution of labels is checked. The behavioural version has a similar structure. An eval of whether an agent searches when it should also needs cases where the agent should not search, or a model that always searches scores perfectly. The checklist states that "One-sided evals produce one-sided optimisation" and extends the check to refusals, tool use, escalation and similar two-sided behaviours.

The human baseline looks in the other direction, at a capable solver. Lacking it, a reader cannot easily tell whether a model's 60% is impressive or embarrassing. The missing 40% is equally unclear, since it could come from the model's limitations or from ambiguity in the tasks.